**Structure-preserving and redesign migrations compared in the Claude Code Migration Kit**

The Claude Code Migration Kit defaults to structure-preserving migrations, which keep the architecture and data structures and change the language. A team that redesigns while migrating uses parts of the kit differently.

| Aspect | Structure-preserving | Redesign |
|---|---|---|
| Rulebook | Lookup table of how each construct translates | Design document describing the new architecture |
| Unit of work | A file | A module or subsystem |
| Bakeoff | Part of Step 2 | Invalid |
| Behavior matching | Step 6 | Unchanged, because it never sees the internals |

The bakeoff pairs two translators in separate contexts, one bound by the rulebook and one unaware that it exists, and has a diff inspector turn every difference into a verdict on a rule. It sits in Step 2 beside the pilot, a run of the production pipeline exactly as the parallel translation fan-out will run it, graded on obedience to the rules rather than on output quality.

Under a redesign, the diff between a rule-following translation and a native one measures the redesign and not the rules. The kit replaces the bakeoff with adversarial review of the design doc itself and with disposable full runs. In such a run the team executes the whole migration cheaply, reviews what came out, fixes the rules and throws the run away.

The Step 6 done-gate can also differ. Normally it requires that every test in the parity referee passes and that the original suite, re-run on the original code, shows zero inherited failures, with both counts written into the report. When a redesign has no inherited suite, the gate becomes the scenario list of the parity referee that was built, with the human's sign-off.